**Q: So I wrote a nice explanation in `reason` for my `ConfigChange` hook in Claude Code, and nobody ever sees it. I tried stderr with exit 2, then `systemMessage`. Which one shows up?**

None of them. When a `ConfigChange` hook blocks the reload after a configuration change, neither you nor Claude gets a message. The `reason` field is accepted but never shown, and stderr on exit code 2 isn't displayed either. The only trace Claude Code leaves is a line in the debug log.

From this hook's JSON output, Claude Code acts on the blocking decision and discards both `systemMessage` and `continue`. Check the debug log when you want to confirm that a block happened.